`GET /v1/organizations/plugin_marketplaces` (List Plugin Marketplaces, in the Plugins API for Claude Enterprise organizations) accepts two types of credential:

- an Admin API key with the `read:plugins` scope or the `read:org_audit` scope
- a Compliance Access Key with the `read:compliance_org_data` scope

The last of these scopes carries a condition: `read:compliance_org_data` is accepted only while the Compliance API is enabled.